An operations manager at a regional insurer watches requests for coverage pile up in every file format imaginable. His staff cannot read them all, and he wonders whether a much bigger company ever faced the same bottleneck and what it decided to do.

AIG did, according to Anthropic's case study "Reinventing commercial underwriting." In 2023, the global insurer recognized that its underwriting process was slowed by manual effort: people had to take in and review data from insurance brokers, clients and third parties across many formats. AIG did not have the resources to review every applicable submission, meaning each request sent in for underwriting review. The company believed those unreviewed submissions represented missed opportunities for growth. Its response was to set out to embed AI at the core of its underwriting business, work that it then pursued in collaboration with Anthropic.